**I built a Specialist in the old Claude Science desktop app and moved my work into Claude. Where did it end up, and can I give it to my team?**

Specialists added from the Claude Science desktop app come over as plugins, so look on your plugins page at https://claude.ai/customize/plugins/yours. In Claude, a plugin can bundle several skills with the connectors they use.

You share a plugin the same way you share a skill, except that you start from your plugins page instead of your skills page. Open the plugin's menu, select **Share**, and add your teammates. This works for plugins you made in Claude and for Specialists that came over from the app. Sharing a plugin needs a Team or Enterprise plan.